An operations manager likes the live pages the plant now gets and thinks of sending the links to a visiting contractor. He asks what is on them and whether anyone outside can already see them.

The Claude for Manufacturing plugin produces two live dashboards, and both are internal pages. The Operations dashboard carries priced downtime, a figure built on the plant's downtime cost per hour. The Quality Register carries customer names and customer-notification deadlines. Both dashboards are private until the user shares them, and no skill in the plugin shares them. Nobody outside can see either page unless the manager shares it himself, so the decision about the contractor is his, made knowing that one page shows what downtime costs and the other names customers and their deadlines.